Seven command files in one folder have become hard for Adaeze, a release engineer, to scan. She would like to sort them by what they do and still have her Claude Code plugin point to all of them.

The advanced example in the plugin-structure skill (plugin-dev plugin, Anthropic's anthropics/claude-plugins-official repository) does this in its sample plugin, enterprise-devops. Commands are Markdown files grouped in category subdirectories. `commands/ci/` has build.md, test.md and deploy.md. `commands/monitoring/` has status.md and logs.md. `commands/admin/` has configure.md and manage.md.

The manifest, `.claude-plugin/plugin.json`, then names each subdirectory as an entry in an array:

```json
"commands": [
  "./commands/ci",
  "./commands/monitoring",
  "./commands/admin"
]
```

The entries are directories, not individual files. Adaeze can make one subdirectory per category and add one array entry for each.